**Q: Why does the Bedrock model name in my Claude Code GitHub Action start with `us.`? Is that a typo I should delete?**

It belongs there. Amazon Bedrock model IDs passed to the Claude Code GitHub Action include a cross-region inference profile prefix, and `us.` is one such prefix. Each profile covers a region group, so choose the prefix for the region group where you granted model access. Cross-region inference profiles need access granted in every region of their region group, not just in one. The ID goes in the `claude_args` input of the action step:

```yaml
- uses: anthropics/claude-code-action@v1
  with:
    use_bedrock: "true"
    claude_args: '--model us.anthropic.claude-sonnet-4-6'
```

If your access was granted in a different region group, swap `us.` for that group's prefix.